**Q: Which shortcuts are banned when Claude writes the final report in the initiating-coverage skill?**

The "NEVER" list in Task 5 (Report Assembly), part of the equity-research plugin in Anthropic's financial-services repository, names four stand-in phrases:

- "This section would include..."
- "Charts would be inserted here..."
- "See financial model for details..."
- "For brevity, we'll summarize..."

In their place Claude is told to write the actual section, insert the actual charts, extract and write out the details, and write in full. Three practices are forbidden as well: skipping sections to conserve tokens, creating abbreviated versions, and referencing external files instead of including their content in the report.